**`inferenceCustomHeaders` in Claude Desktop on 3P**

`inferenceCustomHeaders`, shown in the app as "Custom inference headers", is a managed-configuration key for Claude Desktop on 3P (third-party mode), supported since version 1.8089.0. Its value is an object that maps each header name to a header value, and the app sends those extra headers with every model request. Use it for routing and tenant headers only. Do not put credentials in it, because the key is stored and distributed as plain configuration.